An app that uses the Zoom Video SDK for Windows before the SDK is set up gets error 3, named Uninitialize, and should call `initialize()` first. Video that isn't ready yet is often behind error 2, Internal_Error. Calling an API the wrong way produces error 1, Wrong_Usage, which sends the developer to the API documentation, while 0 is simply Success. These four numbers are the lowest values of `ZoomVideoSDKErrors`, as tabulated in the Windows troubleshooting guide of the Zoom plugin in anthropics/knowledge-work-plugins.